**Q: I'm new to MCP and learn best from examples. Could someone show a Claude Code config for an HTTP server where neither the host nor the key is hardcoded?**

Put this in the `.mcp.json` file at your project root, where Claude Code reads project-scoped Model Context Protocol servers:

```json
{
  "mcpServers": {
    "api-server": {
      "type": "http",
      "url": "${API_BASE_URL:-https://api.example.com}/mcp",
      "headers": {
        "Authorization": "Bearer ${API_KEY}"
      }
    }
  }
}
```

Claude Code builds the URL from the environment variable `API_BASE_URL` plus `/mcp`. When `API_BASE_URL` is unset, the default after `:-` applies and the URL becomes `https://api.example.com/mcp`. The bearer token is taken from `API_KEY`, which has no default here, so set it in your environment.